Noor has inherited a scheduled bug report from a teammate and wants to approve its access afresh under her own account. She re-runs setup, but no browser window opens.

In the Sentry triage quickstart (Anthropic's claude-quickstarts repository), `setup.sh` lists the vault's credentials and skips OAuth if one already matches the MCP URL. Archived credentials are not listed, so archiving the old one makes setup ask again:

```bash
ant beta:vaults:credentials list --vault-id <vault-id>
ant beta:vaults:credentials archive --vault-id <vault-id> --credential-id <credential-id>
./agents/setup.sh
```

Noor finds the vault ID in `claude-lock.json` under `./vaults/sentry-triage.yaml`. She lists the credentials in that Claude Managed Agents vault, archives the Sentry one, runs `./agents/setup.sh` again and approves access in the browser.